"If something our users type gets flagged, whose eyes land on it?" A developer at a farm-equipment dealer hears this while demonstrating a parts-lookup assistant built on the Claude API. The answer depends on how the workspace is set up.

The first check is the same either way: Anthropic's automated safety monitoring, systems that look for patterns of misuse across many requests, examines the traffic, and no person sees the content at that step.

With Enterprise Frontier Safeguards (EFS), in beta for eligible organizations, Anthropic Human Review is always off, and the dealer's own team reviews any findings. EFS requires customer-owned storage, a bucket in the dealer's cloud account.

On Anthropic-managed storage, which is not EFS, with Anthropic Human Review turned on, a small, specialized team at Anthropic can review what the automated monitoring finds.